Scheduling turbine repairs for a wind farm takes many turns of analysis, which one developer runs on Claude Fable 5.2. She wants a different model to write the crew briefing at the end of the same conversation, and she wants that model to see the reasoning behind the schedule.

Claude Opus 5.6 is the choice that preserves it. Claude Fable 5.2 and Claude Mythos 5.2 store their reasoning in thinking blocks, and the two can read each other's blocks. Beyond that pair, Claude Opus 5.6 is the only model that keeps them. For turns that run on any other model, the Claude API drops those thinking blocks. That includes Claude Fable 5.1, despite the shared name. No error flags the loss, because the request succeeds. The carry-over is one-way: a switch from Claude Opus 5.6 back to Claude Fable 5.2 drops the reasoning that Claude Opus 5.6 added.